**Q: Once Claude for Manufacturing is installed, the morning report just starts itself each day, doesn't it?**

Not without a trigger from you, because a plugin cannot wake itself up. Create a scheduled task in Cowork, or use Claude Code's own scheduling, and point it at "run the morning production report for yesterday." The details are in `shared/scheduling.md`.

The report itself, Chain 3 or the morning plant pulse, is built to run unattended once triggered. It asks nothing and it is idempotent, meaning that repeating a run is safe. If last night's export did not land, it still runs and says so at the top of the page.